**The killed command that came back**

A developer runs a web-scraping product on self-hosted Claude Managed Agents. One session's tool call began hammering an unfamiliar host, so he killed the sandbox, where the session's tools run. Shortly afterward the same requests started again.

He skipped the step that comes first. If the agent isn't paused, a new sandbox can repeat the tool call that the old one was running.

The right order is to pause the session's own agent and only then stop the sandbox by hand. That agent can be a coordinator, so he should check which agent the session belongs to and pause that one. Pausing needs an administrator's credential and a suitably prepared terminal, and the same setup serves for the manual stop. Once the agent is paused, he stops the sandbox, force-stops the session's entry in the environment's queue, and revokes and replaces the exposed credentials.